More repeat purchases, without higher returns or lower customer satisfaction, is the goal of an imagined retailer in an example from Justin Wexler, President of Netomi. A regular buyer might be shown a simple reorder option, and a shopper who has only just bought the item would get no prompt for it. Wexler said the likelihood of an immediate sale is weighed during the visit against returns, satisfaction and the longer-term relationship. The method is multi-objective optimization, and it is used by Netomi's Agentic Digital Experience system, ADX.